**Q: My understanding is that Valuation Context in S&P Global's Corp Dev tear sheet isn't a real valuation, yet it stays in even when space is tight. Have I got that right?**

Yes on both counts. In the Corporate Development (Corp Dev) tear sheet from S&P Global's tear-sheet skill, Valuation Context is required for public companies, and it must appear if the tools return valuation multiples. Claude is told not to cut it for space and to cut the Ownership Snapshot (Section 7) first. It is not a formal valuation, since Corp Dev teams do their own DCFs (discounted cash flow analyses). Its job is to supply the market context that the team needs to frame a potential bid.